Every night, a script at a payroll-software vendor copies the agent server's log file into the monitoring system where the rest of the company's telemetry lives. The script breaks often, and the developer who maintains it would like the server to ship its log directly.

Self-hosted Claude Managed Agents 0.20.0 can do that through the `OTEL_LOGS_EXPORTER` environment variable. When the value is `otlp`, the server log goes to your OpenTelemetry collector. On 0.18.0 the same setting does nothing, because that release ignores the variable.

One warning comes with the export: lines in the server log can identify people, and with `otlp` those lines end up in the collector. The value also has to be exact, since 0.20.0 doesn't start on anything besides `otlp`, `console`, or `none`. If you don't want to export the log, unset the variable.